**Making a custom skill quicker to discover**

Faster skill discovery comes from keeping a custom skill's metadata short. Two numbers from the Claude Cookbook guide this: 1024 characters for the field that describes the skill and 64 characters for the field that names it. Those fields are `description` and `name`, and they sit in the frontmatter, the header block of the skill's SKILL.md file. The Cookbook lists this performance strategy for Claude custom skills as Minimal Frontmatter.